**Latest conversation or a choice of conversations**

Two common needs come up when returning to saved work in the Claude Code CLI. To go straight back to the last conversation held in the directory you are in, the flag is `--continue`. To choose among saved conversations, called sessions, through the session picker, the flag is `--resume` with nothing after it.

```bash
# Reopen the newest session for this directory
claude --continue

# Choose a session in the picker
claude --resume
```